**Deciding whether AI Fluency for Scientists fits your needs**

AI Fluency for Scientists is a course on Claude Academy, currently in beta. It is a structured program for learning to approach your work in an AI-fluent way. Four questions help you decide whether to take it.

*Are you the intended learner?* The course is written for working scientists in the life sciences, and bench, computational and clinical researchers are all included. You can start with no AI experience.

*Can you spare the time, and do you need a credential?* There are 40 lessons, which add up to about 3 hours. No completion badge is awarded, so the course will not serve someone who needs a badge to show for it.

*Do you want the skills it teaches?* By the end, a learner should be able to do three things:

- Get help analyzing sensitive data while keeping the data itself unshared.
- Request answers that can be checked, because the code, assumptions and sources are shown.
- Delegate an entire workflow and test whether its result deserves trust.

*Would you use what you build?* The course leaves you with three working products, and each answers a particular complaint. If you are tired of explaining your project again and again, you build a workspace in which Claude already knows your research. If you want to keep up with the literature, you build an agent that finds new papers in your field and reports to you every week. If you cannot tell whether a newly released model matters for you, you build a benchmark of five tasks that shows whether that model is better at your work.